A startup's technical lead watches token usage climb whenever her agent looks up records for a whole team, and she wants a real number before trying another approach. Programmatic Tool Calling (PTC) on the Claude API lets Claude write code that calls tools in the code execution environment, so bulky results can be filtered before they reach the model's context window.

The Claude Cookbook's Python example from November 24, 2025 gives her a reference point. Running `claude-sonnet-4-6`, Claude's code made 8 `get_expenses` calls, one for each engineer from ENG001 to ENG008, against a mock API that can return several hundred records per employee. The response that followed used 4,751 input tokens and 679 output tokens, 5,430 in total. That figure covers one response in one example run. To try the example herself, she needs Python 3.11 or higher, an Anthropic API key and Anthropic Python SDK >= 0.72.